# Decision Guide: Adding an MCP Server in Claude Code 0.2.54

By version 0.2.54, Claude Code, Anthropic's agentic coding tool, offered several routes for adding MCP servers. This guide matches each situation to the route that existed at that time and names the release that introduced it.

**The servers are already set up in Claude Desktop.** The import command from 0.2.36 applied:

```bash
claude mcp add-from-claude-desktop
```

**The server is written out as a JSON string.** The same release, 0.2.36, supplied a command for that form:

```bash
claude mcp add-json <n> <json>
```

**Guided setup is preferred.** The interactive MCP setup wizard, introduced in 0.2.32, added servers with a step-by-step interface:

```bash
claude mcp add
```

This route carries a caveat for later versions, since 0.2.108 deprecated the MCP wizard interface in favor of other MCP commands.

**The servers should be committed with the code.** The "project" scope that 0.2.50 introduced allowed MCP servers to be added to `.mcp.json` files and committed to the repository.

**The server uses the SSE transport.** Support for the MCP SSE transport was added in 0.2.54. Custom headers in MCP SSE server configs came later, in 0.2.106.

Two other additions shipped in 0.2.54 alongside SSE support. Pressing ctrl+r displayed the full output for long tool results, and a message that started with '#' added to Memory quickly.